A veterinary clinic group's developer wrote a regular expression that sorts file IDs from claude.ai chats by their opening characters and picks a download route from the match. It passed the early tests, which used only uploads and one CSV that Claude made.

The Compliance API does not support that shortcut. For downloading content or getting metadata, IDs are opaque strings, and the endpoint is chosen by where the ID came from. Anthropic's Get chat messages example has both of these inside one `generated_files` array:

```
claude_gen_file_01TbR8wAcCeFhJkLnPqStUvX
claude_file_01Qm7RzKdTgWnYbVx3HcLpE5
```

Both go to the endpoint for `generated_files`, so the tool should store the array name with each ID and drop the regular expression. The prefix matters in one case only: deleting files that Claude gave a user. Retrieval needs Claude Enterprise and a Compliance Access Key with `read:compliance_user_data`; deletion also requires `delete:compliance_user_data`.